**How long Message Batch results are kept**

Message Batch results, the outcomes of requests sent to the Claude API together as one batch, stay available for 29 days. The period is counted from when the batch was created, not from when it finished processing. In the Python SDK, results are fetched with `client.messages.batches.results()`, given the batch's ID, once its `processing_status` is `ended`.